**Briefing: Limits and Controls of the Lifesight Connector for Claude**

This briefing summarizes what the Lifesight connector allows Claude to do in a Lifesight workspace and where its authority stops. Lifesight is a marketing measurement platform, and a workspace is where a team's models, experiments and saved plans are explored through the connector.

**Permitted actions.** Claude can compare budget scenarios, forecast outcomes and create scratch optimizations through the connector. It can also save named plans when a user asks for that.

**No financial effect.** None of those actions transfers money or makes a payment, and none changes what is spent on advertising platforms. A saved plan therefore leaves spending on advertising platforms as it was.

**Human approval for defaults.** Saving a plan and making it the workspace default are different steps. The second one requires separate approval from a human, given inside Lifesight, so the connector does not set the default by itself.

**Access.** Authentication uses OAuth. What the connector can reach follows the workspace membership and permissions of the user's Lifesight account. The user is able to end the link by revoking the connection in Lifesight.

**Packaging.** A Lifesight plugin for Claude Code also exists. It is optional and is distributed separately, so a team that adopts the connector is not required to take the Claude Code plugin as well.